Suppose a project runs one Claude agent on Microsoft Foundry and another on Google Cloud, and both agents should maintain project context across multiple sessions. The same feature covers both deployments, and on the Google side it makes no difference whether Anthropic or Google manages the Claude Models on Google Cloud offering. That feature is Claude's memory tool, which all three platforms make available for every model by way of the Messages API.